**Q: I heard someone at Mid-Ohio Food Collective with no engineering background got code into production using Claude. Is that true?**

Yes, according to Anthropic's case study of the Ohio food bank. A member of its technical support team, who was not an engineer, was set up on Claude Tag, the tool the team briefs in Slack to work through the codebase of its FreshTrak pantry software and open pull requests. She was talked through her first task over the phone. Mark Mollenkopf, Director of Software Engineering, found her pull request waiting in Slack by the time he got home, and it went to production the next day. "She's not an engineer. She is now," Mollenkopf said. "That's why she wanted to be on our team."